**Q: Can I override a browser tool's description through `configs`? And do I have to list every member in there?**

No to both. In a client toolset entry on the Claude Messages API (`browser_toolset_20260801` or `computer_toolset_20260801`), `configs` is keyed by member name, and each value accepts just two fields, `enabled` and `defer_loading`. A description or any other field is rejected, and so is a member name that the toolset doesn't have.

List only the members you're changing:

```json
{
  "type": "browser_toolset_20260801",
  "configs": { "javascript_exec": { "enabled": true } }
}
```

Members you leave out keep their defaults. An absent value, an empty `{}` and a restated default are equivalent. If you do set `defer_loading`, every enabled member needs the same value.